**Q: New here. In the Claude Cookbook "Tool evaluation" example, what inputs does the calculator tool take, and why do the agents keep complaining about it?**

The example calculator tool in that Python recipe (September 2025) takes a single parameter, `expression`, which holds the math to evaluate. Its schema has no tool description, meaning no text that tells the model what the tool can do. That gap drove the complaints. In the sample report (the recipe's agent loop sets the model to `claude-sonnet-4-6`), agents flagged the missing description task after task. The mortgage task's feedback called the description "completely absent", which made it difficult to understand what expressions are supported. The quadratic task's feedback blamed the missing description for the agent's initial errors with `sqrt()` and the `^` operator.